A developer who wants traces of Claude usage first has to decide where tracing is configured. One route runs through application code, with a tracer provider plus SDK options. The other runs through a destination that is added in the Console or with the Admin API. Claude Platform calls these routes SDK tracing and API tracing, its two kinds of OpenTelemetry support, and what each one covers is different.